**`model`: accepted values and fallback**

`model` (`Model` in C# and Go) sets the default model for both new and running sessions in Claude Tag. It accepts either a model ID or a model line such as `opus`, up to 128 characters, and the organization must be able to use that model with Claude Tag. The nearest level that sets it decides the value. When no level does, it is `null`, which means the product's default model. The Claude Tag API is a beta limited to Claude Enterprise organizations.